After years of regional delivery work, Luis has built up a large balance in his hotel loyalty account and has never spent any of it. With an anniversary approaching, he wants to know where those points would go furthest.

His points are Wyndham Rewards points, and the Wyndham Hotels and Resorts plugin for Claude lets users explore how to use and maximize them for free and discounted nights around the world. The plugin's Claude marketplace listing includes a sample prompt of this kind: "Which Wyndham hotel near a beach in Europe gives me the best value for 100,000 Wyndham Rewards points?" Luis can ask a similar question in Claude with his own point balance and preferred destination, then continue to Wyndham Hotels & Resorts to book.